**Q: Before I build cache pre-warming into our Claude service, how much time does it really save? Are we talking seconds?**

In one published measurement it saved a fraction of a second. Pre-warming means writing the shared prefix into the Claude API prompt cache ahead of real traffic, so the first user request reads it from cache. A Claude Cookbook test from November 2, 2026 ran Haiku 5.5 at low effort on a 146,000-token prompt, and pre-warming cut the first answer's wait from 1.0 to 0.8 seconds (median of five runs).

The saving grows with prompt length, because a cold read takes longer the more tokens it has to process. Latency also changes with service conditions, so results may not replicate from run to run.